Keeping a Claude agent's page reading within chosen sites and within a token limit is done through settings on a single entry. For an agent running in Managed Agents, the site restriction is a domain list written with no paths, so `example.com` fits and `example.com/article` does not. The size restriction is the `max_content_tokens` parameter. Both are placed on the `web_fetch` entry of the agent toolset, where web fetch is on by default once that toolset is added.